`allowedMcpServers` and `deniedMcpServers`, two keys in Claude Code's managed settings, were changed back in Claude Desktop v6.28899.2 (2026-11-19) to how they worked before 6.6395.0. In Chat and Cowork, they don't apply to MCP servers listed under Settings > Developer, so servers that they had stopped run again. An administrator who wants the two lists to apply there sets `desktopMcpServersListScope` to `all` in the place where those two keys are set.